Settings > Capabilities > Saved logins is where you manage the website logins that Claude uses to sign in for you in its browser. Select a login, and you have three options: switch it between "Ask every time" (you approve each sign-in with your passkey) and "Always allow" (Claude can sign in without asking), select "Update password," or select "Remove." Saved logins are in beta and rolling out gradually on Pro, Max, and Ultra plans, and they can be managed only while you're in the US.